**Q: Planning a big test run next quarter. Could I let three months of my Claude Max API credits pile up and spend them all at once?**

You can't bank them. The Claude API credits included with Max, Ultra, and Team plans have no rollover, and whatever is unused expires at the end of each billing cycle. Three idle months on Max don't add up to $300 USD.

A new credit arrives in the linked Claude Console organization each billing cycle, shortly after your plan payment is processed. Annual plans follow a monthly rhythm for both events, so credits arrive monthly and unused ones expire monthly. The expiry date is shown under **Promotional credits** on the Console's Billing page.